Write access to Google Sheets must be verified, never assumed, before Claude builds a review grid there. If a `gdrive` or `gsheets` MCP connection can write or create files, that route is preferred. Calling the Google Sheets API through ADC (gcloud application-default credentials) comes next. With neither available, Claude writes CSVs, tells the user to import them into Sheets, and adds `format-instructions.md` so that color coding and data validation can be applied manually. This order of preference comes from the Google Sheets spec of the tabular-review skill in Anthropic's corporate-legal plugin.